`escape_possible` is a field that the `ncr-writeup` skill in Anthropic's Claude for Manufacturing plugin sets on a nonconformance report (NCR). It applies when the customer locations are unchecked and shipment is plausible, as shown by orders for the suspect parts promised before today or a customer named on the NCR. An escape, meaning suspect parts reaching a customer, is then possible, not ruled out. Claude is told to leave `escape_detected_at` null, draft the customer notification marked conditional on the shipment check, and name that check as an action with an owner to fill.